A revenue operations director oversees data from three customer-facing teams and needs to tell each team lead which subjects to write up. One lead asks whether leads and opportunities go in the same place. The domain files suggested by the data-context-extractor skill in Anthropic's Data Analyst plugin separate them. Each file is a reference for one area of data:

- `sales.md` covers CRM, pipeline and opportunities.
- `marketing.md` covers campaigns, attribution and leads.
- `support.md` covers tickets, CSAT and response times.

Leads therefore belong in `marketing.md` with campaigns and attribution, while opportunities belong in `sales.md` with the pipeline and CRM data. The director hands `support.md` to the help desk lead, who documents the tables and metrics behind tickets, CSAT and response times.